**Error codes of Revoke API Key**

Revoke API Key, the Claude API's beta organization endpoint `POST /v1/organizations/api_keys/{api_key_id}/revoke` for turning a key off permanently, has two specific error codes: `api_key_requester_unconfirmed` and `sandbox_egress_restricted`. Each of them comes with HTTP status 403. These two are not the only possible failures, because this endpoint, like any Claude API method, can also return the general HTTP errors.